**Rejected by a few seconds**

A marina's berth-booking plugin was stuck in a failed publish. The script had logged its first try at 09:14:07 by the build machine's clock, and the plugin it found afterwards was stamped slightly before that. A strict comparison threw out what may have been the script's own work.

This comparison is part of recovering from a failed Create a plugin request in the Plugins API on Claude Platform. When the resent create returns `409 plugin_name_taken` with a `details.plugin_id`, you get that plugin and go on with it if it is yours and its `created_at` is not earlier than your first attempt. Your clock and the server's clock can differ, so allow for that difference when you compare the two times. The ownership test still applies: `created_by` must be an `api_actor` with your key's `api_key_id`.